**We've been paying per use for Claude on Google Cloud and traffic is growing. If we want provisioned throughput later, is it offered on whichever endpoint we happen to use?**

Don't assume so. What holds across the board on Claude Models on Google Cloud (Google managed) is pay-as-you-go: the global, multi-region and regional endpoint types all accept that traffic. Provisioned throughput has to be verified for the specific model and endpoint type.

To check, go to Google Cloud's "Anthropic's Claude on Google Cloud models" documentation and open the page for your model. It shows which endpoint types offer provisioned throughput for that model. Repeat the lookup if you change models, since the answer is given per model.